A retired engineer has agreed in principle with his financial advisor, Devin, that his holdings should move into the strategy Devin recommends. Then he asks the question that stalls the meeting: what might the switch mean for his taxes?

Devin is an existing 55ip client, which is the condition for using the J.P. Morgan Asset Management (55ip) connector for Claude. The connector is used to evaluate the potential tax implications of transitioning a client portfolio. Transitioning means moving a client's existing holdings into a new or recommended investment strategy, which is the step the engineer is weighing.

With the connector, Devin can generate a personalized Tax Transition Proposal for the portfolio and explore the potential tax implications of the proposed move. The connector produces proposals only and creates no transactions, so he can study the question before he and his client decide how to proceed.